The `journal-entry-prep` skill in Anthropic's finance plugin describes three depreciation methods for fixed assets:

- **Straight-line:** (Cost - Salvage) / Useful life. The skill calls this the most common method for financial reporting.
- **Declining balance:** an accelerated method that applies a fixed rate to net book value.
- **Units of production:** a method based on actual usage or output compared with the total expected.